**Four Misconceptions About Building a Claude Support Chatbot in Python**

**"All instructions and company facts belong in the system prompt."** Separating instructions from the conversation that way is tempting, but Anthropic's guidance is that Claude works best when most prompt content is inside the first `User` turn. Role prompting is the sole exception. In an example insurance bot, the system prompt is an `IDENTITY` string in `config.py` that casts Claude as Eva, a friendly and knowledgeable AI assistant for Acme Insurance Company.

**"A prompt should be drafted as one long block."** Complex prompts are better split into subsections and written part by part, one task after another. Debugging gets easier because an individual part can be changed quickly. The insurance bot keeps its company information in a Python string constant with XML tags around the content, shown here in shortened form:

```python
STATIC_GREETINGS_AND_GENERAL = """
<static_context>
Acme Insurance offers the following products:
- Car insurance
- Electric car insurance
- Two-wheeler insurance

Business hours: Monday-Friday, 9 AM - 5 PM EST
Customer service number: 1-800-123-4567
</static_context>
"""
```

The full constant also holds the company's about text. Car insurance and electric car insurance details get their own constants in the same `<static_context>` format.

**"More rigid direction is always better."** Claude needs enough direction and context to respond appropriately, and it also needs enough flexibility to handle a wide range of customer inquiries.

**"Slow replies mean switching models right away."** Lowering the effort level, the setting that can be reduced for faster replies, comes first. If retrieval-augmented generation (RAG), tool use or long prompts still leave replies too slow, Claude Haiku 5.5 is the model to try. Its fastest setting is `low` effort, which suits chat and short tool tasks.